**Q: I got a 503 with `block_not_recorded` while working with connector blocks in Anthropic's organization API. What state did that leave things in, and what should I do?**

The operation is partly done. In Anthropic's beta Connector Request Blocks API, `block_not_recorded` means that the members waiting on the connector were denied, but the Connector Request Block could not be recorded. That block is the record that blocks one directory connector for the organization, and it is the missing piece. Repeat the request to finish.

The error comes with HTTP status 503, and its `details` field is a `BetaBlockNotRecordedErrorDetails` object that carries the same code:

```
error_code: "block_not_recorded"
```

A separate 503 error, `block_not_removed`, covers the opposite case of a block that could not be removed.